Iterating a streaming tool runner that operates Claude's browser toolset (beta) produces stream objects, so logging a finished message takes one more call. In the TypeScript SDK, build `runner` with `client.beta.messages.toolRunner` and `stream: true`, loop over it with `for await`, and await the completed message of each stream. Python loops with `for stream in runner` and calls `stream.get_final_message()`. The TypeScript method is `finalMessage()`.

```typescript
for await (const stream of runner) {
  console.log(await stream.finalMessage());
}
```